Claude Code generates a name automatically for each background session shown in agent view (`claude agents`, a research-preview feature). When launching a session from the shell, you can choose the label yourself so that its row is easy to spot among others. This command makes the row read `flaky-test-fix`:

```bash
claude --bg --name "flaky-test-fix" "investigate the flaky SettingsChangeDetector test"
```

The option responsible is `--name`, passed alongside `--bg`, the flag that starts the session in the background.